# Self-test: alternate command names in Claude Code

An alias is a second name for the same Claude Code command. Cover the answers and work through these questions.

**1. A teammate tells you to type `/continue`. What happens?**
It runs `/resume [session]`. Given an ID or a name, it resumes that conversation, and given nothing, it opens the session picker.

**2. Some entries in that picker carry the label `bg`. What are they?**
They are background sessions, meaning sessions detached from the terminal to keep running.

**3. An old note mentions `/routines`. Does that name still work?**
Yes, as an alias of `/schedule [description]`. Cloud scheduled tasks were formerly called routines. The command creates, updates, lists, or runs them, and Claude guides the setup through conversation. You can ask about a scheduled task's recent runs as well.

**4. How do `/review`, `/ship:review`, and `/code-review` differ?**
The first two are both aliases for the third, which checks code for correctness bugs.

**5. What does `/review 1234` examine, and what does a bare `/review` examine?**
The first reviews pull request 1234, and the second reviews the current diff. A branch or a path can also be the target.

**6. Which command gives a deep review in the cloud?**
`/code-review ultra` does.

| Alias | Command it runs |
|---|---|
| `/continue` | `/resume` |
| `/routines` | `/schedule` |
| `/review` | `/code-review` |
| `/ship:review` | `/code-review` |